**Design note: a Claude agent that builds spreadsheets over several sessions**

*Context.* Written for a design dated November 2025. An analyst works with an agent on the Claude API over many days. The agent calls data tools repeatedly, uses thinking, and delivers Excel workbooks.

*Producing the files.* Agent Skills, in beta since October 16, 2025 as `skills-2025-10-02`, are folders of instructions, scripts and resources that Claude loads dynamically for specialized tasks. Excel (.xlsx) was among the four formats with an Anthropic-managed prebuilt Skill at launch, next to PowerPoint (.pptx), Word (.docx) and PDF. The design adopts the Excel Skill and enables the code execution tool, which every Skill required.

*Growth within one session.* Tool results and thinking blocks accumulate as the work proceeds. Context editing, which manages conversation context automatically, addresses both. Its beta of September 29, 2025 cleared older tool calls and results on approach to token limits, and the expansion of October 28, 2025 added `clear_thinking_20251015` for thinking blocks.

*Continuity between sessions.* The analyst's preferred workbook layout, stated on Monday, has to be available in Thursday's separate conversation. The memory tool, launched in beta on September 29, 2025, enabled Claude to store information and consult it across conversations, so the design assigns this need to it.

*Sizing requests.* An earlier prototype measured its input before deciding how many tokens to ask for. The design drops that step. With the `model_context_window_exceeded` stop reason, also introduced on September 29, 2025, an application could request the maximum possible tokens with no calculation of input size.

*Risk.* Skills, context editing and the memory tool had each launched as betas, which the team records in its dependency list.